**Does Anthropic SDK tracing cover tool calls, or only the API requests?**

*My agent loops through several tools per task, and I assumed I'd have to instrument each of those by hand.*

Both are covered when the tools run through the SDK's tool runner. With OpenTelemetry, the Anthropic SDK can emit spans for two kinds of work. The first is requests: each request that the SDK sends gets one span. The second is tool uses: each tool use that the tool runner runs gets one span too. A task in which the SDK sends three requests and the tool runner runs two tool uses therefore has three request spans and two tool-use spans. Note the condition on the second kind, which is tied to tool uses executed by the tool runner. All of these spans can be viewed nested in your own traces.